**A new check for "refusal" appeared above my response parsing**

*Beginner here. Claude Code upgraded my model and inserted a condition before the line that reads the reply. What is it for?*

You are looking at refusal handling, one of the steps in `/claude-api migrate` from the `claude-api` skill. A Messages API response carries a `stop_reason` field, and the migration adds a test for this value:

```text
stop_reason: "refusal"
```

The test is placed before your code reads the response content, so a refused request is detected first. The same step also updates any fallback code that was written against earlier preview shapes. If your project contains such code, expect edits there as well.